**Q: Now that the Claude Platform on AWS exists, am I right that Bedrock is still the route where AWS processes the data? Who is it meant for?**

That's right. Claude on Amazon Bedrock keeps AWS as the data processor and operates within the AWS boundary. In its May 11, 2026 announcement, Anthropic described Bedrock as a good fit for companies that have strict regional data residency requirements or that need their data processed exclusively within AWS's infrastructure. The Claude Platform on AWS works differently: Anthropic operates it, and data is processed outside the AWS boundary. Anthropic suggests that option for companies that want the full Claude Platform experience.